**A run cut short, or a run whose end is never reported**

Two surprises can follow the cleanup of a session in Claude Managed Agents (beta). In the first, a workflow run that was still open has ended; that is the effect of archiving the session when the call succeeds. In the second, code tracking the session's runs never hears that they finished; that follows a successful delete, after which no `workflow_run` event reports their end. The third possibility for either call is a 400 error, which `idle` status doesn't prevent. Stop the runs or wait them out before archiving or deleting.